Errors in the bounding boxes of a non-fillable PDF form are meant to be caught before text is written onto the page. For that reason Claude is told to run a validation on fields.json, the file describing where each entry goes, every time, and to correct whatever is reported there before moving on. The command is `python scripts/check_bounding_boxes.py fields.json`. This instruction, worded "Always validate bounding boxes before filling", is Step 2 in the FORMS.md guide of the pdf skill in anthropics/skills.